Bea named her team's MCP server `anthropic-skills`. After an update, Claude Code still runs its tools, but its skills and prompts have vanished.

Claude Code 2.1.282 (September 24, 2026) reserved the names `anthropic-skills` and `claude-ai`. MCP servers configured under either name listed no skills or prompts, though their tools still worked; renaming the server in the MCP configuration lists them again. Skill folders, command files and workflow commands in those namespaces stopped loading. The allow rules `Skill(anthropic-skills:*)` and `Skill(claude-ai:*)` covered only skills synced from claude.ai. A plugin so named still loaded but yielded name ties to synced skills.

Version 2.1.283 (September 25, 2026) reverted the reservation of `claude-ai`: items so named loaded again, and `Skill(claude-ai:*)` became an ordinary prefix rule. That revert concerned `claude-ai`, so Bea should rename her `anthropic-skills` server.